Phases are how a developer follows a certain kind of background job in Claude Managed Agents (beta), and every thread in that job can be read as well. The job comes from a program the agent wrote: it runs many agents phase by phase, defining them itself or choosing them from a developer-provided list, and then combines what they return. The server carries out the whole program as one workflow run, and the approach is named dynamic workflows.